**Timestamps from the future, and yesterday's numbers**

When a plant data source has timestamps later than now, it is flagged `future_timestamp`. The morning report then assigns that data no age and tells readers its dates are untrustworthy. Old data gets similar honesty: yesterday's data is never quietly carried into today's report. The reasoning is that people believe a production report and act on it, which makes one built on stale data worse than having none. Both rules belong to the freshness step of `daily-production-report`, a skill in the Claude for Manufacturing plugin.